The public anthropics/claude-code-playground repository on GitHub never receives entries from a CI (continuous integration) job, bot, webhook or scheduled task. Its README says, "CI only checks; it never publishes." The only automation there is Dependabot, which keeps the pinned GitHub Actions current, and the CLA check.